One step of the Amazon S3 setup cannot be done through the API, and that is getting the setup file, which you fetch from the Claude Console whichever method you choose. Most of the remaining work can be automated. If you want a repeatable script, or you look after many workspaces, use the Admin API to set up customer-owned storage for Enterprise Frontier Safeguards (EFS, in beta). Otherwise, the Claude Console can be used to connect and test the bucket directly.